Cache hits and free context window space pull in opposite directions when a Claude API conversation carries thinking blocks from earlier turns. Leaving the blocks in place holds the prompt cache intact and reduces what is spent on input tokens. Removing them saves context space, but the cache becomes invalid at the spot where they were removed. A developer sets this balance with the `keep` parameter of `clear_thinking_20251015`, part of context editing (beta header `context-management-2025-06-27`).